**`$USER` in the macOS memory directory command**

`$USER` stands for your own username in the command that creates the memory directory on a macOS host for a Claude Managed Agents self-hosted worker (beta):

```bash
sudo mkdir -p /System/Volumes/Data/mnt/memory && sudo chown "$USER" /System/Volumes/Data/mnt/memory
```

If the worker runs as another user, put that user's name in place of `"$USER"`. A different location is possible when the path in the `synthetic.conf` line matches it, though Anthropic has tested only `/System/Volumes/Data/mnt`.